Sharing a prototype with colleagues, and looking at or trying what others have made, is handled at Spotify through one internal channel. Niklas Gustavsson, who serves as Chief Architect and VP of Engineering, mentioned it to Anthropic's Boris Cherny in Office Hours alongside the simple way Spotify had built to create end-to-end prototypes in its mobile apps and backend. He called it "an internal app store for those prototypes."